**Modeling a grant that phases out over two years**

*Our funder may step down gradually instead of ending all at once. Claude already charted the full loss in one year. Can it show the slower version?*

It can. In the same Claude app chat, ask Claude to stretch that one scenario across time. A taper looks different from a one-time cut and can change your read on what's survivable. If the lost-grant case is Scenario A, try:

```
What if the grant doesn't drop all at once? Say we lose half in year one and the rest in year two. Redraw Scenario A across two years and tell me if that changes the read.
```